In a planning meeting for a crossword-clue generator, someone reads that the team's Claude model has been marked "Deprecated" and asks whether puzzles will stop generating tomorrow.

That label does not shut the model off. In Anthropic's model lifecycle, Deprecated means a model is still functional but no longer recommended. Anthropic provides a recommended replacement for a deprecated model and assigns it a retirement date; once the model is retired, requests to it fail. Anthropic also warns that deprecated models are likely to be less reliable than active models, which are the fully supported ones, and advises moving workloads to active models for the highest level of support and reliability.

For the crossword team, the plan is to note the retirement date, find the named replacement, and schedule the switch to finish before that date.